**How do I make a Claude batch item fail loudly when its thinking blocks don't match the history?**

Set `prefix_mismatch_behavior` to `"error"` in that item's thinking settings:

```json
{
  "thinking": {
    "type": "adaptive",
    "block_binding": {
      "prefix_mismatch_behavior": "error"
    }
  }
}
```

In the Message Batches API this object belongs in the item's `params`, and the setting uses the beta header `anthropic-beta: thinking-binding-controls-2026-08-01`. The item then resolves as `errored` when one of its thinking blocks fails the prefix check, meaning that content before the block changed after Claude produced it, or that a thinking block between others was left out or moved. This applies to models with preserved thinking, for example `claude-opus-5-6`. Left unset, the item has its invalid blocks dropped or, on some models, possibly let through.